`plan-zoom-product`, `plan-zoom-integration`, `choose-zoom-approach`, `design-mcp-workflow` and `debug-zoom-integration` are internal routing skills in the Zoom plugin for Claude (`partner-built/zoom-plugin`). They remain in the plugin as automatic routing helpers. According to the plugin's README, they are no longer part of the public slash-command surface. Each has its own folder and `SKILL.md` file under `skills/`, such as `skills/choose-zoom-approach/SKILL.md`.